**Limiting which sites a sandboxed agent reaches**

Ibrahim wants his dependency-updating agent's sandbox to reach the package registry and little else. A teammate had done this in TypeScript by listing domains, but Ibrahim's Python type checker did not recognize the same keys, so he had silenced it with ignore comments.

He was on an old release of the Claude Agent SDK for Python. Version 0.1.71 added four fields to `SandboxNetworkConfig`, the type for sandbox network settings: `allowedDomains`, `deniedDomains`, `allowManagedDomainsOnly` and `allowMachLookup`. The change brought parity with the TypeScript schema and let Python users configure network allowlists with proper type hints.

The names are spelled in camelCase even in Python. After upgrading, Ibrahim kept the registry's domain under `allowedDomains` and removed the ignore comments.